**`--effort ultracode` (Claude Code CLI)**

`ultracode` is one of the values of Claude Code's `--effort` flag, which sets the effort level for the current session. It requests `xhigh` effort with ultracode turned on. This value requires Claude Code v2.1.203 or later, and, as with the flag's other options, the levels available depend on the model.

```bash
claude --effort ultracode
```